When an accountant needs to see a Ramp bill along with its approval chain, find a card transaction, reimbursement, vendor or bill by searching, or pull up the GL (general ledger) accounts and accounting fields, Claude can do it on request. These read-only lookups come from NumbersGame Ramp, a Claude marketplace plugin that shows a client's Ramp business next to its QuickBooks Online or Xero books.